**In Claude Academy's AI Fluency course, are the ways people work with AI the same thing as the 4Ds?**

No, they are two separate lists. "AI Fluency: Framework & Foundations" names three key ways in which people collaborate with AI: Automation, Augmentation, and Agency. The 4Ds are the core competencies of the AI Fluency Framework, namely Delegation, Description, Discernment, and Diligence. One list therefore holds three ways of collaborating and the other holds four competencies. Both are introduced in the lesson that follows the course introduction, which also explores why AI Fluency matters in a rapidly evolving technological landscape.